**Q: Is `anthropic-dangerous-direct-browser-access: true` always enough to get a browser request through to the Claude API? If not, is there a Console toggle to force it?**

No on both counts. The header is required for cross-origin (CORS) requests sent directly from a browser, but some organization and workspace settings block those requests even when the header is included. Two such settings are Legacy zero data retention (Legacy ZDR) and HIPAA readiness.

Nothing in the Claude Console overrides the block. Where it applies, route calls through your own back end. The block covers only requests with an `Origin` header, which browsers add and server-side HTTP clients normally don't, so have your server create a new request to the Claude API.